Validation code still has a job after Claude API structured outputs are turned on. Take a headline field that must fit a narrow banner: the application needs its own check on how long the returned string is, because the API leaves that limit unenforced. Certain nonstandard keywords in a schema are left unenforced too. These exceptions, string lengths and some nonstandard keywords, hold equally for JSON outputs set with `output_config.format` and for inputs to tools marked `strict: true`.